The invention-intake skill in the ip-legal plugin of Anthropic's claude-for-legal repository gives three green flags (✓) for its obviousness screen. Teaching away means that the prior art expected the opposite result or said the approach would not work. Unexpected result means that the combination produces something a person of ordinary skill in the art (POSA) would not have predicted. Long-felt need means that the problem was known and attempts to solve it had failed.